**Q: I thought any admin could use trusted organizations for Managed Agents sandboxes. A colleague says some accounts can't. Who's excluded?**

Your colleague is right. In Claude Managed Agents (beta), the trusted organizations list lets another organization's API keys and access tokens work in your sandboxes, but it isn't available when the session's organization (the one that runs the session) meets any of these conditions:

- HIPAA readiness is turned on.
- The organization is on Claude Platform on AWS.
- The organization is on Claude Models on Google Cloud (Anthropic managed).
- A K-12 school or district owns it.

A single match is enough. Those organizations have to move the Claude API calls out of their `limited` sandboxes instead, for example to a narrow custom tool or to their own servers.